One call to `POST /v1/organizations/spend_limit_increase_requests/{id}/approve` has two effects in a Claude Enterprise organization. First, the member who asked for more usage receives a per-user spend limit at the `amount` that the admin supplies. Second, the member's increase request changes from `pending` to `approved`, which is a terminal status. The endpoint is part of the Spend Limits API, is unavailable to Claude Console organizations, and accepts only an Enterprise Admin API key with the `write:spend_limits` scope.